After a configuration change, the operator of a library cataloging service wants proof that it took effect. A quiet server tells her little, since agents might simply have no large tasks today.

She turned off dynamic workflows on self-hosted Claude Managed Agents. That beta feature lets an agent write a script that starts many agents and combines their results. The direct test is to try creating an agent with this multiagent configuration:

```json
{ "type": "multiagent_20261001", "workflows": { "type": "enabled" } }
```

With workflows off, the server returns a `400` error that includes `this server runs no workflows`. Here the error is the desired result. The test follows adding `enabled: false` under `workflows:` in the settings file and applying the change. Previously opened workflow runs may still be active, since they continue until they finish or are ended.